**Q: I've been asked to lead our company's rollout of Claude Enterprise. Is there any training on the deployment side?**

Claude Academy has a course on that subject, titled "Deploying Claude Enterprise with confidence: The five decisions that shape your rollout". It appears under "Learn the products" in the course catalog. Plan for 2.5 hr: the course has 14 lessons and 1 quiz, and it offers a completion badge. As the subtitle says, it is framed around five decisions that shape a rollout. At 2.5 hr, it has the longest listed duration in the "Learn the products" group, where the other courses range from 45 min to 1.5 hr.